**Which parts of generated code the sandbox covers**

Priya, a platform engineer, set up Claude Code's sandbox months ago. Her team is now trying the experimental setup in which Claude writes a script that makes many tool calls at once, and she assumes that everything the script does is confined.

That assumption is only partly right. In Code Mode, which is off by default, Claude writes JavaScript and Claude Code runs it in the session. Sandbox settings apply to the shell commands that this code runs, and to nothing else in it. The JavaScript itself runs outside the sandbox, and so do its file tool calls, web tool calls, and MCP tool calls.

Since Priya wants the JavaScript and those calls isolated as well, she needs a boundary around the whole program. The way to get one is to run Claude Code in a container or a virtual machine.